Planning for some overshoot is part of choosing a spend cap for a Claude Managed Agents session. Each running thread may finish the one model request that carries the total over the cap, and when async tools are in use, scripts and calls that remain open can keep going and add more cost. This follows from how the session budget is enforced: it limits the start of new work through a pre-request gate, checked before every model request.